`chatway-support-insights` is the analysis skill in WooCommerce Customer Support by Chatway, a plugin in the Claude marketplace. It analyzes Chatway customer conversations to identify three things: recurring issues, support trends and knowledge gaps. Uses given for the skill include weekly support inbox reviews, live chat trend analysis and support quality audits.